**Where does the model ID go when defining a managed agent?**

Hi all, learning Claude Managed Agents in C#. I want a coding helper on `claude-opus-5-6`, but I'm unsure how the model and the built-in tools get attached.

**Answer.** Put the ID inside a `BetaManagedAgentsModelConfigParams`, and pass the agent toolset, a `BetaManagedAgentsAgentToolset20260401Params`, in `Tools`:

```csharp
using Anthropic.Models.Beta.Agents;

var toolset = new BetaManagedAgentsAgentToolset20260401Params
{
    DefaultConfig = new() { PermissionPolicy = new BetaManagedAgentsAutoPolicy() },
    Configs =
    [
        new BetaManagedAgentsWebFetchToolConfigParams { Enabled = false },
        new BetaManagedAgentsWebSearchToolConfigParams { Enabled = false },
    ],
};
var agent = await client.Beta.Agents.Create(new()
{
    Name = "Coding Assistant",
    Model = new BetaManagedAgentsModelConfigParams { ID = "claude-opus-5-6" },
    System = "You are a helpful coding assistant.",
    Tools = [toolset],
});
```

`System` holds the system prompt. This toolset keeps both web tools off and uses the `auto` permission policy, under which a tool call can pause for your approval. The method is a beta one. Agents persist, so run it once in setup and save `agent.ID`.